Kwame, a data analyst who is new to the Claude API, has pasted his Python function into a new chat on Claude.ai. He wants Claude to write the structured description of its arguments for him, but he is staring at the message box without knowing how to word the request.

What he needs is a tool schema, the JSON specification that tells Claude what arguments a function expects and how to use it. With Anthropic's tool use documentation attached as context and the function code in the message, a suitable prompt is:

```
Write a valid JSON schema spec for the purposes of tool calling for this function. Follow the best practices listed in the attached documentation.
```

The second sentence points to the attachment, so Kwame includes the documentation along with his function. He then copies the generated schema into his code file.